**Our bucket was rejected for transcripts. Can we still attach it for anything else?**

*We use the Admin API to attach customer-owned storage to a workspace under Enterprise Frontier Safeguards. The request sets both `safeguards_storage` and `transcripts_storage`, and it comes back as a 400 about the transcripts part. Are we completely blocked?*

Not necessarily. In Enterprise Frontier Safeguards (beta) on Claude Platform, a failed check changes nothing, so your `safeguards_storage` value wasn't attached either. Drop `transcripts_storage` and resend the otherwise identical request. When Anthropic accepts that version, the workspace gets `safeguards_storage` attached and nothing else. This option is open whichever check refused the bucket in `transcripts_storage`. Acceptance isn't guaranteed, though: the trimmed request can itself return `transcripts_storage_required`.